**I've always figured 750k words per million tokens for Claude. Still a good rule of thumb?**

That estimate fits only models from before the current tokenizer, which arrived with Claude Opus 4.7. A tokenizer is what splits text into tokens, so it determines how much text a given token count holds. On the current Claude tokenizer, 1M tokens corresponds to roughly 555k words, or about 2.5M Unicode characters. Earlier models fit around 750k words into the same 1M tokens. When you size documents against a 1M-token context window on a model with the current tokenizer, work from 555k words; the older figure would overstate how much text fits.